The HIPAA Implementation Guide is Anthropic's reference for HIPAA readiness, the data handling arrangement for organizations that work with protected health information (PHI). It sets out two things: the requirements of the arrangement and the features that it covers. Customers of Claude in Microsoft Foundry, which is an eligible service for HIPAA readiness when its conditions are met, can find the guide at https://trust.anthropic.com/resources.